**`type` selects the meaning of a posted session event**

`POST /v1/sessions/$SESSION_ID/events` accepts several kinds of client input in Claude Managed Agents (beta header `managed-agents-2026-04-01`), and the `type` of each event says which kind it is:

- `user.message` sends a user's message.
- `user.custom_tool_result` returns the output of a tool the client ran.
- `user.tool_confirmation` allows or denies a paused tool call.

Every one of them is wrapped in a top-level `events` array in the request body:

```json
{ "events": [{ "type": "user.tool_confirmation", "tool_use_id": "sevt_abc123", "result": "deny" }] }
```